**Q: I assumed that revoking a setup token on a Claude Enterprise MCP tunnel undoes whatever was done with it. A colleague says there's still an audit step. Who's right?**

Your colleague. A setup token's holder can add a certificate authority (CA) to the tunnel, and revoking the token leaves any such CA in place.

So, once for each token, print the CA fingerprint of each install of the tunnel and ask the Owner to compare those fingerprints with **Certificates** on the tunnel's page. The comparison reveals a listed CA that nobody can account for. If your network uses a forward proxy, don't expect its CA among them. When no setup token was ever created for the tunnel, you can skip these steps.